**Q: Besides asking questions, what working habits does the create-plugin command in plugin-dev set for Claude?**

The core principles of `/plugin-dev:create-plugin` list five more. Claude should load plugin-dev skills with the Skill tool when they are needed, for example plugin-structure, hook-development and agent-development. For AI-assisted development it should use three specialized agents: agent-creator, plugin-validator and skill-reviewer. It should follow best practices by applying patterns from plugin-dev's own implementation. Skills it creates should follow progressive disclosure, which here means lean skills backed by references and examples. Finally, Claude is to track all progress with TodoWrite throughout all phases of building the Claude Code plugin.